Kwame operates an LLM gateway for a logistics company. His logs show Claude Desktop asking for usage figures at moments when nobody was sending a message, and he suspects a bug.

The traffic is expected. Claude Desktop sends `GET /api/oauth/usage` to the gateway to fetch the user's limits, and several triggers have nothing to do with chatting. A request arrives when the app starts, when the user returns to the app, and after a limit resets. Opening **Settings > Usage** causes one right away, then another every five minutes while the page is open in the active window.

Requests also follow Claude's replies, at most once a minute for a user at 75% or more of a limit and at most once every five minutes otherwise. Claude Desktop doesn't request limits with a static API key or the `x-api-key` auth scheme.